During a week of debugging, Lena, a game developer, prints values to the console constantly, and her hookify rule about console logging keeps firing. She wants it silent for now but does not want to rewrite it later.

Every rule for the hookify plugin, from Anthropic's claude-plugins-official repository, has a required boolean field called `enabled` in its frontmatter. The writing-hookify-rules skill defines two values: `true` makes the rule active, and `false` disables it so that it won't trigger. This lets a rule be switched off without deleting the file.

Lena changes one line in her rule file:

```yaml
enabled: false
```

The pattern and the message stay as they were. When she finishes debugging, she sets the line back to `enabled: true`.